Mid-afternoon, a cost accountant asks Claude for the daily production report and gets a page offered in the conversation. She expected it to refresh the operations dashboard that the plant looks at each morning and wonders whether something broke.

Nothing broke. In the Claude for Manufacturing plugin, only the `morning-plant-pulse` skill, the overnight chain, publishes the Operations dashboard. The `daily-production-report` skill run on its own keeps offering its page in the conversation, and so does the plugin's Chain 4.

The skill gives its reason directly: "Two dashboards showing the same numbers is how a meeting ends up arguing about which one is right." If the accountant wants the dashboard refreshed, she can ask for the pulse with a phrase such as "update the operations dashboard."